A match on `fdrl_`, `ANTHROPIC_AUTH_TOKEN` or `ANTHROPIC_PROFILE` points to a Claude API access token. Hits on `sk-ant-`, `ANTHROPIC_API_KEY` or `claude_code/routines` indicate an API key or a Claude Code routine token, while `ANTHROPIC_WORK_SECRET` and `ANTHROPIC_ENVIRONMENT_KEY` mark self-hosted worker credentials. Look for all eight in the deployments, agent prompts, repositories and files that your sessions rely on, and review vault credentials for API keys of any Claude organization. This is how to find the Claude credentials used in Claude Managed Agents (beta) `limited` sandboxes.